**Our customers love to ramble, and one message often covers a refund, a product question and a connectivity complaint. I assumed the model just knows which matters most. Wrong?**

That assumption isn't safe. When a customer raises multiple issues in a single interaction, a Claude API ticket classifier such as one on `claude-haiku-5-5` might have difficulty identifying the primary concern.

Clarify how intents (the categories that describe what a customer wants) are prioritized. With that ordering, Claude can better rank the intents it extracts and pick out the main one. A team might write, for instance, that Refund Requests outrank Network Connectivity, which in turn outranks Product Information. That order is only an illustration, and the real ranking is your team's to set.